In Anthropic's claude-for-legal repository, the privacy-legal plugin's `use-case-triage` skill determines whether a data processing activity needs a privacy assessment. It holds that "We already do something similar" is not a triage. Its reasoning is that existing processing that was never assessed does not grandfather new processing. Where the new activity is materially different in scale, purpose or data category, the skill tells Claude to triage it fresh.